The business-pulse skill in Anthropic's Small Business plugin limits how Claude proposes a recurring schedule for the pulse report, which has Monday and Friday presets. The instruction reads: "Offer a cadence once, after a pulse the owner found useful. Don't ask twice." It fixes both the timing of the offer, which follows a useful pulse, and the number of offers, which is one.